**Rewording a no-Markdown rule for a plain-text field**

*Python SDK, Claude Opus 5.6. Output goes into a field that shows raw asterisks. System prompt says "Do not use markdown in your response." Better phrasing?*

Describe the result you want instead of naming what to avoid. Telling Claude what to do is a more effective way to steer formatting than telling it what not to do, so swap the prohibition for a description of prose:

```python
client = anthropic.Anthropic()

message = client.messages.create(
    model="claude-opus-5-6",
    max_tokens=1024,
    system="Your response should be composed of smoothly flowing prose paragraphs.",
    messages=[
        {"role": "user", "content": "Describe the benefits of unit testing."}
    ],
)
```

The new sentence gives the model a target, paragraphs that flow, where the old one only ruled something out.